# Decision guide: where to look when Entra ID logins don't match Claude seats

This guide is for admins of Claude Enterprise plans and Console organizations that use SCIM provisioning (automated seat creation) alongside single sign-on (SSO) in Microsoft Entra ID.

**Do SCIM and SSO read different fields?**
Find the SCIM side under Enterprise applications → [Claude SCIM app] → Provisioning → Provisioning logs. In a recently provisioned person's Modified attributes, read the value mapped to `emails[type eq "work"].value`. Find the SSO side in the email claim under Enterprise applications → [Claude app] → Single sign-on → Attributes & Claims. Source attributes that point to different fields confirm an email mismatch.

**Is the Claude app an OIDC app?**
If so, the SSO side is under App registrations, not Enterprise applications. Open the Claude OIDC app, click "Token configuration," check the `email` optional claim, and cross-reference it with the SCIM attribute mapping. When `email` isn't configured as an optional claim, add it there.

**How many people are affected?**
- Most or all, with the same format difference: the problem is systemic, and the fix belongs in the SCIM attribute mapping config.
- Only one or two: check those user profiles directly in Entra.

**Is it time for Claude Support?**
Contact Support in any of these cases:
- The SCIM and SSO attributes look identical, yet people still can't reach their seats.
- You need confirmation of the email that Claude recorded during SCIM provisioning for specific people.
- Ghost accounts (wrong-email seats) or rogue free orgs need cleanup.
- People get an out-of-seats error although contracted seats are available.

Include your organization's domain, the affected person's email, and screenshots of the attribute mappings.